**The person who runs the account, not the prompts**

At an online tutoring company, several teams build on Claude, and one platform engineer looks after the organization's account. She writes no prompts. She wants to know which programmatic interfaces exist for overseeing the account, so that she can list them in her runbook.

Claude Platform provides three APIs for administration and governance:

- the Admin API
- the Usage and Cost Analytics API
- the Compliance API

These form their own group, apart from features such as prompt caching or custom tools that the product teams use when sending requests to Claude. When the finance lead asks about usage and cost, the Usage and Cost Analytics API is the one to look at first. Her runbook gets three entries under administration and governance, one for each API.